When designing an alert for failures of your own Amazon S3 bucket in the Enterprise Frontier Safeguards beta, don't base it solely on what the Admin API reports. A day's check by Anthropic may end with no result, and then `healthy` can still say `true` and `last_checked_at` doesn't move, even for a bucket that no longer works. Look at the bucket's contents as well: during periods when you're sending requests, watch whether new objects appear under `slab/` or `safeguards-data/slab/`.